**Q: How do I find out where an agent proxy profile was actually put into effect? I thought profiles could only apply org-wide.**

They can apply to narrower scopes too. A Claude Code agent proxy profile is a reusable bundle of access policy, and binding it to a scope applies that policy to Claude Code sessions in the scope. The Compliance API records the binding as a `ccr_agent_proxy_profile_bound` activity.

Three fields describe the binding:

- `profile_id` is the profile that was bound, for example "capp_01HX...".
- `scope_kind` is the kind of scope: "organization", "environment", "account", or "agent".
- `scope_id` is the identifier of the particular scope.

Read `scope_kind` first, since it tells you what sort of thing `scope_id` identifies.